Revoking a certificate authority (CA) that is in use makes requests through a Claude Enterprise MCP tunnel fail. An Owner revokes the old install's CA only when nothing else relies on it. That decision comes up when you remove the first install while changing the tunnel's certificate option. Early or last in the procedure, the removal uses the first install's own name and its own directory.